**What gets thrown when I abort a request myself?**

*I plan to cancel in-flight Claude calls on server shutdown using an `AbortSignal`. I figure that can't be an `APIError`, since the API did nothing wrong. Anthropic TypeScript SDK.*

It will match an `APIError` check. The SDK throws `APIUserAbortError` in two situations: you abort a request through the `signal` request option, which takes an `AbortSignal`, or you call `abort()` on a stream from `client.messages.stream()`.

Your reasoning about the cause holds, because this error comes from neither a failed connection nor a 4xx or 5xx response. A check such as `err instanceof Anthropic.APIError` still catches it. If your `APIError` branch raises alerts or counts failures, test for `APIUserAbortError` ahead of it so that shutdown cancellations are handled separately.